After an MCP client receives an Identity Assertion JWT Authorization Grant (ID-JAG) issued by Okta, the Enterprise-Managed Authorization flow has it exchange that grant for an access token. The exchange uses the JWT bearer grant, `urn:ietf:params:oauth:grant-type:jwt-bearer`. Within Okta, this accepting step comes with Okta for AI Agents, and the component that takes the Okta-issued ID-JAG is a custom authorization server.